**`enableArtifact` and other ways to disable Claude Code artifacts**

`enableArtifact` is the Claude Code setting that controls artifacts, the live pages Claude Code publishes to claude.ai. Setting it to false in a settings file turns them off for your own sessions, regardless of your organization's setting:

```json
{
  "enableArtifact": false
}
```

Turning off the **Artifacts** row in `/config` writes that same value to your user settings. The deprecated `"disableArtifact": true` also works. Two other options are setting `CLAUDE_CODE_DISABLE_ARTIFACT=1` and adding `Artifact` to `permissions.deny`.